Bling MCP, the Claude marketplace plugin that connects a Bling ERP account to Claude, names three groups as its intended users: e-commerce sellers, multi-channel merchants and developers. Its listing describes these users as people who rely on Claude to manage, analyze and automate their daily business operations. MCP in the plugin's name stands for Model Context Protocol.